A people-operations analyst builds hiring reports and often has to find particular records, check what fields they hold, and look up how the product works. She wants to know whether Claude would have the means to do such lookups in Ashby, her company's applicant tracking system.

The tool list on the Ashby plugin's Claude marketplace listing is the place to check. It names 16 tools in total. Four of them concern record lookup: `describe_object_fields`, `filter_records`, `search_records_by_name` and `get_record_details`. A fifth, `search_product_docs`, is listed directly after `get_upcoming_interviews`.

The listing supplies the names of these tools without parameters or individual descriptions, so she can compare the names with her needs: fields, filtering, search by name, record details and product documentation. The other 11 tools include `get_candidate` and `create_candidate`.